How far back should a developer read when hunting for new ways to reduce Claude API latency? The cutoff is the release date of the model the application's code uses now; entries from that date onward in the Claude Platform release notes are the ones to scan. New features, models and settings also show up on the features overview page, so a thorough search covers both pages.